# Worked Example: Filling In test-runs.json for modernize-verify

In step 5 of `/code-modernization:modernize-verify`, a command of the Code Modernization plugin, Claude writes `analysis/$system/equivalence/test-runs.json` once, using paths and words only. `$system` is the system name. Suppose the legacy runs locally, it refused one fresh input, and `analysis/$system/INTENT.md` exists but does not say behavior must match exactly, quirks included.

```json
{ "date": "YYYY-MM-DD",
  "legacy": { "ran": true, "how": "one line: how the legacy runs here", "why": "" },
  "leftOut": [ "F17: the legacy loader refused it (duplicate keys)",
               "malformed records not tried: INTENT.md does not ask for an exact match, quirks included" ],
  "suites": [ { "module": "<module>", "name": "unit tests", "command": "<the exact command>",
                "junit": ["modernized/$system/<module>/target/surefire-reports"],
                "log": ["analysis/$system/equivalence/unit.test-output.txt"], "skippedReason": "", "note": "" } ],
  "canaries": [ { "module": "<module>", "change": "<what you broke>",
                 "junit": ["analysis/$system/equivalence/canary/<module>"], "log": [] } ] }
```

The second `leftOut` line exists because malformed records (letters or blanks in a numeric field, a stray tab, a wrong length, a blank line) have no end, and the old system tolerates each in its own odd way. They are tried only when `INTENT.md` demands an exact match with quirks, or when there is no `INTENT.md`.

Each suite and each canary (a test run against a deliberately broken copy) needs `junit` or `log`, because a file the proof pack cannot parse is no evidence. `module` is the folder name under `modernized/$system/`, though an uplift's entries may name a unit. A `note` states the cause first, in under 250 characters.

Had the legacy been unable to run, `legacy.ran` would be `false` with a `why`, the proof would be trace-based, and the verdict could not be PROVEN.

The proof pack comes next:

```
python3 "${CLAUDE_PLUGIN_ROOT}/scripts/proof_pack.py" $system $module
```

Omitting `$module` covers all modules. The script writes `analysis/$system/VERIFICATION.md` and `VERIFICATION.json`, and exit 1 only means "not PROVEN".